A paginated tool list is one that a Model Context Protocol (MCP) server hands back in several pages instead of one response. It affects both halves of wrapping that server as custom tools in Claude Managed Agents (beta). The script that declares tools on the agent has to declare every page, not just the first. The self-hosted sandbox worker, which connects to the server and serves the tools, must then list the same pages that were declared.